# Three Valuation Methods Compared

The valuation-methodologies reference that ships with the initiating-coverage skill (equity-research plugin, Anthropic's anthropics/financial-services repository) treats three methods as primary in equity research. They answer different questions and carry different typical weights when combined.

| | Discounted cash flow (DCF) | Trading comps | Precedent transactions |
|---|---|---|---|
| Basis | Present value of projected cash flows | How public markets value similar companies | Prices paid for similar companies in M&A |
| What it provides | Intrinsic value from fundamentals | Current market valuation | M&A value and control premium |
| Typical weight | 40-60% | 25-40% | 15-25% |
| Stated reason | Fundamental value, though it assumes accurate projections | Reflects current market sentiment | Less relevant unless M&A is likely |

**Measuring the gap between comps and precedents.** The two multiple-based methods can be set against each other directly. The analyst takes the target's last-twelve-months (LTM) EBITDA, or earnings before interest, taxes, depreciation and amortization, and multiplies it once by the precedent EV/EBITDA multiple and once by the trading comps multiple, where EV is enterprise value. Dividing the precedent EV by the trading EV and subtracting 1 gives the implied control premium. In the illustrative case, LTM EBITDA of $450M produces $5,850M at the 13.0x precedent multiple and $4,950M at the 11.0x trading multiple, an implied premium of 18%.

**Why all three are used.** In the reference's conclusion, using the methods together makes a robust framework for fair value. It places the emphasis on understanding which assumptions drive each method, and on presenting a well-reasoned valuation range that takes several scenarios and methodologies into account.